**`resume`, `continue: true`, and `continue_conversation=True` with a session store**

`resume`, `continue: true` (TypeScript), and `continue_conversation=True` (Python) each make the Claude Agent SDK ask an attached `SessionStore`, an external transcript mirror, for a transcript before it spawns the Claude Code subprocess. With `resume`, the SDK requests the session whose ID you passed. With `continue: true` or `continue_conversation=True`, it requests the store's newest session.

```python
# A specific session
ClaudeAgentOptions(session_store=store, resume=session_id)

# The store's newest session
ClaudeAgentOptions(session_store=store, continue_conversation=True)
```